One OAuth token can serve two of the MCP servers bundled with the Zoom Plugin for Claude, provided that it carries both the main Zoom MCP scopes and the Zoom Docs MCP scopes. A token with that combination may be set as the value of `ZOOM_DOCS_MCP_ACCESS_TOKEN`, used for the Zoom Docs server, and of `ZOOM_MCP_ACCESS_TOKEN`, used for the main server.